**Launching Claude Enterprise soon. What needs to be done first?**

Work through the Claude Enterprise pre-launch checklist, which has nine items:

1. Review the important considerations before setting up identity management.
2. Verify your domain, then configure and test single sign-on (SSO).
3. Configure user provisioning.
4. Complete a security review with your IT and information security teams.
5. Document your data retention policies.
6. Configure access to the Compliance API and Audit logs.
7. Set up Connectors.
8. Assign admin roles.
9. Complete the Claude Code seat configuration.

Order matters within the second item, since SSO can't be configured until the domain is verified. All of this belongs to the technical setup that precedes launching Claude to your organization.